Eleven tools appear on the Claude marketplace listing of a plugin for real-time social media data. Three have names that begin with the word Topic: `Topic`, `Topic_Time_Series`, and `Topic_Posts`. The other eight are `List`, `Cryptocurrencies`, `Stocks`, `Creator`, `Post`, `Search`, `Fetch`, and `Authentication`. All of them belong to the LunarCrush plugin.